`usage` is one of two fields, along with `model`, that the runner in a `/claude-api build-eval` eval records for every case. The runner is the script that runs a Claude-powered app against each input. Recording these two fields does not depend on which side-channel metrics (per-case measurements besides output quality, such as latency or cost) were selected during setup. Because they are always captured, `cost_usd` can be added later by an owner who left cost unselected at first.